Kindora, a funder prospecting platform for nonprofits built with Claude and Claude Code, was accepted into three accelerators, according to Anthropic's case study. They are the AWS/Deloitte Social Entrepreneur Accelerator, the Blackbaud Social Good Startup Program and Camelback Ventures. One of the three, Camelback, provided Kindora with an investment in the form of a $50,000 SAFE Note.